**Do mid-conversation tool changes work on Claude Sonnet 5?**

*I assumed every Claude 5 generation model has it.*

Claude Sonnet 5 does not support it. Mid-conversation tool changes, the Claude API beta that adds and removes tools between turns while the cached prefix survives, is available on these models:

- Claude Opus 5, Claude Opus 5.6, Claude Opus 5.5 and Claude Opus 4.8
- Claude Fable 5, Claude Fable 5.1 and Claude Fable 5.2
- Claude Mythos 5, Claude Mythos 5.1 and Claude Mythos 5.2
- Claude Sonnet 5.6 and Claude Sonnet 5.5
- Claude Haiku 5.5

To stay in the Sonnet family and use the feature, choose Claude Sonnet 5.5 or Claude Sonnet 5.6.